**Carrying knowledge from one Claude Code session to the next**

Persistent learning across sessions, storage that is session-aware, and recall that routes automatically are the features promised by one memory plugin in the Claude marketplace. It holds its memory in a Cognee knowledge graph and can run either in local mode or with Cognee Cloud. That plugin, built for Claude Code, is called Cognee Memory.